**Finishing a Slack workspace's unfinished Claude Tag setup**

If a Slack workspace's Claude Tag setup was never finished, settings on its page or a channel's page are kept but not applied, and the page says "These settings aren't applied while Claude Tag setup is incomplete for this workspace or channel." Completing the setup resolves it. The way in is the button next to that notice, labeled **Resume** *workspace* **setup**; viewed from a channel's page, the label carries the name of the channel's workspace.